A product manager, Hiroshi, is writing a ticket for his developers: "the customer clicks a link and signs up for the program themselves." The developers ask which value tells Anthropic's API that this is what the link is for.

The Claude API's beta Create Action URL endpoint (`POST /v1/user_profiles/{user_profile_id}/action_urls`) takes an `action` in its body that describes what the person opening the URL does. The action that matches the ticket is a `BetaUserProfileEnrollEndUserAction` object, written `{"type": "enroll_end_user"}`. With it, the end user that the user profile represents enrolls in a program. It is the one action variant listed for this endpoint. Hiroshi adds the full body to the ticket:

```json
{"action": {"type": "enroll_end_user"}}
```

The resulting link sends the profile's end customer to the Verification Portal.